**Choosing where one job is processed**

Daniel's team shares a workspace with three other teams. He wants one of his jobs to be processed in a different part of the world than the rest, and he is about to ask the administrator to change the setting for everybody.

He can choose the location in the request instead. The `inference_geo` parameter of the beta Messages API (`POST /v1/messages`) specifies the geographic region for inference processing, which is the model's work of generating the response. It is an optional string in the request body:

```json
{"inference_geo": "<region>"}
```

A request that doesn't specify `inference_geo` uses the workspace's `default_inference_geo`. The other teams can keep leaving the parameter out and stay on the workspace default, while Daniel sets it only on the requests that belong to his job.